**Code review question: a teammate's C# wrapper around the Claude SDK ends with one `catch (AnthropicException)`. What should I flag?**

Flag two missing branches. `AnthropicException`, in `Anthropic.Exceptions`, is the SDK's broadest class, but two failures reach your code as .NET's own exception types and pass it by:

- A client timeout, meaning the SDK stopped waiting, throws `TaskCanceledException` from `System.Threading.Tasks`.
- A connection that drops in mid-stream throws `IOException` from `System.IO`.

Ask for both to be caught explicitly. `CallClaudeAsync` below stands in for your own method that calls the SDK.

```csharp
try
{
    await CallClaudeAsync();
}
catch (AnthropicException)
{
    // error responses, stream error events, pre-response connection failures
}
catch (TaskCanceledException)
{
    // client timeout
}
catch (IOException)
{
    // connection dropped in mid-stream
}
```